# Worked example: summarizing bash, text editor and code execution results

A developer wants one log line for each execution-related block in a beta Claude Messages API response (`POST /v1/messages`). The Python below works on parsed JSON.

Suppose the response includes this block, shown with placeholder values:

```json
{
  "type": "bash_code_execution_tool_result",
  "tool_use_id": "<tool use id>",
  "content": {
    "type": "bash_code_execution_result",
    "content": [{"type": "bash_code_execution_output", "file_id": "<file id>"}],
    "return_code": 0,
    "stderr": "",
    "stdout": "done\n"
  }
}
```

The inner `bash_code_execution_result` has the same field names as a `code_execution_result`: string `stdout`, string `stderr`, numeric `return_code`, and a `content` array of output blocks with a `file_id`. The output blocks are typed `bash_code_execution_output` in the first and `code_execution_output` in the second. One branch can serve both.

The bash block could have held a `bash_code_execution_tool_result_error` instead. Its `error_code` is `invalid_tool_input`, `unavailable`, `too_many_requests`, `execution_time_exceeded` or `output_file_too_large`.

A `text_editor_code_execution_tool_result` block has four possible contents: a view result, a create result, a str_replace result, or a `text_editor_code_execution_tool_result_error`. That error shares four codes with bash (`invalid_tool_input`, `unavailable`, `too_many_requests`, `execution_time_exceeded`), and its fifth is `file_not_found`. It also has a nullable `error_message`.

```python
def summarize(block):
    inner = block["content"]
    kind = inner["type"]
    if kind in ("bash_code_execution_result", "code_execution_result"):
        files = [o["file_id"] for o in inner["content"]]
        return f"exit {inner['return_code']}, files {files}"
    if kind == "text_editor_code_execution_tool_result_error":
        return f"{inner['error_code']}: {inner['error_message']}"
    if "error_code" in inner:
        return inner["error_code"]
    return kind
```

For the sample block, the function returns `exit 0, files ['<file id>']`.